**I attach a confirmation screenshot to every action. Why does that break on `switch_tab` and `close_tab`?**

Those are tab-management members of the browser use tool (`browser_toolset_20260801`), along with `new_tab` and `list_tabs`. The Claude API renders their successful results from the `browser_state` block, so `content` must be exactly that one block, without an image or text. Anything else returns `invalid_request_error`.

`new_tab` has an added requirement: exactly one `tab_opened` entry, matching the active tab. Its `content` looks like this:

```json
[
  {
    "type": "browser_state",
    "tabs": [
      { "tab_id": "tab-1", "title": "Documentation", "url": "https://example.com/docs" },
      { "tab_id": "tab-2", "title": "Pricing", "url": "https://example.com/pricing", "active": true }
    ],
    "state_changes": [{ "type": "tab_opened", "tab_id": "tab-2" }]
  }
]
```

A failed tab call is different: it returns error text and no block.